The sprint plan for a homeowners-association portal reserves two days for teaching the agent to work with Word minutes, Excel dues ledgers, PDF notices and PowerPoint meeting slides. Most of that work is unnecessary on Claude Managed Agents (beta).

Anthropic supplies pre-built skills, which are ready-made packages of expertise for common document tasks: `docx` for Word, `xlsx` for Excel, `pdf` for PDF and `pptx` for PowerPoint. Custom skills have to be authored and uploaded first, but the pre-built ones already exist in every workspace, so the developer can go straight to attaching them when creating the agent. In Python, an agent handling minutes and notices would pass:

```python
skills=[
    {"type": "anthropic", "skill_id": "docx"},
    {"type": "anthropic", "skill_id": "pdf"},
]
```

On Amazon Bedrock the route differs, because agents there get skills from folders.